Whether you must write your own tool-calling loop for the Claude API depends partly on your language. In Rust the answer is yes: use the manual agentic loop, where your code handles each request and tool result. Projects in C#, PHP, Ruby, Go, Java, TypeScript or Python have another option, because those seven SDKs include the tool runner, a beta helper that drives the loop automatically.